**The Group category of Zoom's classic OAuth scopes**

Group is one of the categories in the Zoom plugin's classic scopes reference, kept in the `anthropics/knowledge-work-plugins` repository. It contains three scopes, each with a short description:

- `group:read:admin`: "View groups"
- `group:write:admin`: "View and manage groups"
- `group:master`: "View and manage sub account's groups"

The first is limited to viewing. The other two add management, and `group:master` is the one whose description refers to a sub account.